**Q: I use Claude Code on Microsoft Foundry. I clicked Yes on the "Can Anthropic look at your session transcript" question, so Anthropic has it now, correct?**

Not yet. On Microsoft Foundry, Amazon Bedrock, Google Cloud's Agent Platform, and signed-in Claude apps gateway sessions, selecting Yes on that follow-up to the session rating doesn't upload anything. Claude Code writes the payload to a local archive in this directory:

```
~/.claude/feedback-bundles/
```

Nothing leaves your machine until you forward that file yourself. The archive holds the same payload that would otherwise be uploaded: the conversation transcript, any subagent transcripts, and the raw session log file. Known API key and token patterns are redacted, while source code, file contents, and other conversation content are included as-is.